`new Anthropic()` creates the client object of the Anthropic TypeScript SDK, through which requests to the Claude API are sent. The constructor accepts an `apiKey` option:

```typescript
const client = new Anthropic({
  apiKey: process.env["ANTHROPIC_API_KEY"]
});
```

The value shown here matches the default. The SDK reads the `ANTHROPIC_API_KEY` environment variable on its own, so the option can be left out when that variable holds the key.